The README of regulatory-legal, the Regulatory Counsel Plugin in Anthropic's claude-for-legal repository, states that "Every output is a draft for attorney review — cited, flagged, and gated — not a legal conclusion." By its account, the plugin reads the documents, applies the user's playbook, finds the issues and drafts the memo, while a lawyer reviews, verifies and decides. The README adds that privilege markers are applied conservatively so nothing waives by accident, and that consequential actions such as filing, sending and executing are gated behind explicit confirmation.